The ActVox plugin for Claude, which reads and updates a shared ActVox workspace, includes four skills, three slash commands and one worker. Its skills are actvox, actvox-document, actvox-html-page and actvox-team-setup. Its slash commands, each written with a leading slash, are /actvox-inbox, /actvox-setup and /actvox-status. The remaining component, actvox-worker, works a single ActVox assignment or @mention.